Little prompt engineering (refining the instructions sent to a model), a short integration time and outputs of high quality are the three points one CTO raised about adding Claude to his company's platform. The platform helps pastors turn sermons into content, and its switch was to Claude Sonnet. This assessment came from Andy Waters, CTO of Pulpit AI, as quoted in Anthropic's customer case study.